**Nothing in my request body mentions data retention, so why does it count as a breaking change for `claude-opus-5-6`?**

The rule is about your organization's retention arrangement, and a request can fail on it even when every parameter is valid. Claude Opus 5.6 requires 30-day data retention unless your organization is eligible to use it with zero data retention (ZDR). It is a Covered Model. The models you would migrate from are not: Claude Opus 5.5, 5, 4.8, 4.7, 4.6, 4.5 and 4.1, and Claude Sonnet 5, 5.5 and 5.6. Code that runs on one of those can therefore stop working after the model ID changes. On the Claude API, a request that doesn't meet the requirement returns a 400 error.